**Q: Google Cloud shop here. Google managed or Anthropic managed: does either one lack Opus 5.6, and do the IDs differ?**

A: Both have it, and the ID is identical. Claude Models on Google Cloud comes in a Google managed offering and an Anthropic managed offering, and Claude Opus 5.6 is available in each as `claude-opus-5-6`. That is also the string the Claude API uses, so the model ID stays the same whichever of the three you call. Because Google Cloud is a cloud platform, check the model-specific data retention requirements first: Claude Opus 5.6 requires 30-day retention unless your organization is eligible to use it with zero data retention.